**A test failed in Cypress Cloud and I'd like Claude to pull up the failure screenshot. Can the Cypress plugin do that from the command line?**

It can, through the `cypress-cloud-cli` skill. In the Cypress plugin for Claude, this skill runs the `cy-cloud` CLI, a command-line tool, to inspect Cypress Cloud. Failure screenshots are among the things it can look at, together with organizations, projects, runs, specs, tests and Test Replay data. The skill is meant for conversations in which the user mentions Cypress Cloud or `cy-cloud`, so a question about a failed test in Cypress Cloud is the sort of request it was written for.